A researcher at a think tank edited her Claude Desktop settings to name a server to run sessions on. Now no session starts, and Farid, the administrator, notices that his centrally pushed proxy and restart timing have stopped applying on her laptop.

Farid's profile sets only app-behavior keys, such as update and proxy settings, so what the device connects to is still set in the local configuration, which a user can edit. When a user names a server there to run sessions, Claude Desktop refuses that server and can't start a session. Most app-behavior keys then stop applying, including the update, restart and re-check timing keys and the network proxy keys. `disableAutoUpdates`, `updateViaUpdatesHost` and `releaseChannel` still apply.

To prevent this, Farid sets the connection in the profile. On a device that only signs in to claude.ai, he sets `deploymentMode` to `1p` (Claude Desktop 4.16336.0 or later).